The Planning Center listing for Claude, found in the Claude marketplace, includes three pairs of tools named for lists, workflows and fields. The list tools are `people_lists` and `people_list_results`. The workflow tools are `people_workflow_cards` and `people_workflow_categories`. The field tools are `people_field_data` and `people_field_definitions`. Each of these six names begins with the `people_` prefix.